`wait` calls aren't limited to moments when async work is pending. Under async tools on the Claude Messages API, declaring the wait tool (`wait_20261101`) in `tools` allows Claude Opus 4.8 and newer models to call it in any response, including one where no call is running. Such a response has a `stop_reason` of `tool_use` and a block like this:

```json
{ "type": "tool_use", "id": "toolu_02", "name": "wait", "input": { "timeout_seconds": 120 } }
```

The API doesn't answer it for you, so your application has to.